Validation errors in a bulk job can be avoided by first sending a single request of the same shape to the Messages API as a dry run. Failed requests call for retry logic, progress calls for regular status monitoring, and a very large dataset becomes more manageable when broken into multiple batches. These four practices are recommended for working with Claude's Message Batches API.